**OpenSSH Server 9.5 and disconnected Claude Desktop sessions on Windows**

Microsoft's OpenSSH Server 9.5 lets a Claude Code task on a Windows remote machine keep running while Claude Desktop is disconnected from the SSH session. The behavior isn't limited to that one server. A task also continues with any other SSH server that lets a program outlive the connection that started it.